**The "Search and reference chats" setting in Claude**

"Search and reference chats" is a setting a user can turn on when Claude cannot search past chats for earlier work. It comes up in Claude Academy's "phone a friend" prompt, which finds reviewers for a piece of work. If the user says that work came from an earlier chat, Claude is to search for it, and if it can't, to explain how to turn the setting on. The other option is for the user to paste the content into the conversation.